**Mid-run, my Claude API agent got `stop_reason: "max_tokens"`. Should the tool loop keep spinning on that?**

No, the loop exits. The client tool loop, in which your application runs the tools that Claude requests and sends back the results, continues only while `stop_reason` is `"tool_use"`. Every other value ends it, including `"end_turn"`, `"max_tokens"`, `"stop_sequence"` and `"refusal"`.

Leaving the loop can mean either of two things. Claude may have produced a final answer, or it may have stopped for another reason that your application should handle. Check the `stop_reason` value after the loop and deal with a case like `"max_tokens"` or `"refusal"` in your own code.